**Credentials in the URL do not open a private marketplace repository**

Embedding a username and token in a GitHub address to get a private plugin marketplace checked produces a `400`. The same status comes back for a host other than github.com, a port besides 443 or 80, extra path segments like `/tree/main`, a URL over 2,048 characters, no URL at all, an unexpected field, or a non-object JSON body. These are the request rules of `validate_repository` in the Claude Enterprise Plugins API, whose `repository_url` takes only `https://github.com/{owner}/{repo}` (`.git` allowed). With the Python SDK:

```python
client = anthropic.Anthropic()

report = client.organization.plugin_marketplaces.validate_repository(
    repository_url="https://github.com/example-org/claude-plugins",
)
```